A member whose claude.ai upload is denied may have to take the file off before the typed message will send. What explains the refusal varies: certain screens and older app versions can show only a general error, or nothing. In the usual case, the message has two parts, the AI security server's `deny_reason` first and the organization's custom blocked prompt message second. This is how a deny appears in file checks, the Inference hooks beta for Claude Enterprise organizations.